An on-call site reliability engineer has two needs. She wants help in the moment while she is chasing a live failure, and she wants fixable bugs handled while she works on other things. She asks whether one tool covers both.

Seer, the AI debugging agent in Sentry's software monitoring platform, works in both modes, according to Anthropic's case study. In the background, Seer root-causes and fixes the most actionable bugs. It also helps developers in real time. Both modes run on the same Claude Managed Agents infrastructure, which provides Sentry with a secure agent runtime, sandboxing and lifecycle management.

The background work targets the most actionable bugs rather than every bug. When Seer has a diagnosis, a Claude agent on Managed Agents implements the change and creates a pull request for a developer to review.